**Q: The Claude Code extension in VS Code has been acting strange since this morning. Before I uninstall everything, is there a basic first step?**

Yes, and it doesn't involve uninstalling. Start by updating the Claude Code extension in VS Code's Extensions view. After that, reload the editor window:

1. Open the Command Palette, the searchable list of VS Code commands, with `Cmd+Shift+P` on Mac or `Ctrl+Shift+P` on Windows and Linux.
2. Run **Developer: Reload Window**.

Do them in that order: update first, reload second. This is the opening move whenever the Claude Code VS Code extension isn't working. If the problem is still there afterward, note the exact error message or symptom and look for the fix that matches it.